`next_page` is one of the two top-level fields in a response from List User Activity (`GET /v1/organizations/analytics/users`), the Claude API endpoint that gives Claude Enterprise organizations per-user metrics when called with a `read:analytics` key. The other field, `data`, is the array of user activity rows. `next_page` holds an opaque cursor string identifying the following page of results, and its value is null once no more results remain.